During a test webinar, a QA analyst watches the presenter freeze her shared slides for a minute and then continue. He asks the developer what the Windows viewer app should do at each of those moments, and whether a pause should tear down the view.

The Canvas API example in the Zoom plugin's Windows guide to the Zoom Video SDK answers with a switch on the share status inside `onUserShareStatusChanged`. The Canvas API is the approach in which the SDK renders the share to the app's window. The example subscribes on Start or Resume and unsubscribes on Stop. On Pause the subscription remains active, and the app may show a "Paused" overlay.

```cpp
switch (status) {
    case ZoomVideoSDKShareStatus_Start:
    case ZoomVideoSDKShareStatus_Resume:
        SubscribeToShare(pShareAction, userName);
        break;
    case ZoomVideoSDKShareStatus_Pause:
        break;
    case ZoomVideoSDKShareStatus_Stop:
        UnsubscribeFromShare(pShareAction, userName);
        break;
}
```

`SubscribeToShare` and `UnsubscribeFromShare` are the example's own helper methods.